Six of nine known PD-L1 binders outscored every negative on a three-program mean of ipSAE interface confidence, although one of them, the de novo binder DBL1_03, cleared the negatives by just 0.10. Its 0.34 came from the full ESMFold2 configuration, which placed it on five seeds of five (0.57–0.66), while fast ESMFold2 and Protenix did not place it. The other five scored at binder-anchor level: natural and engineered PD-1 at 0.83 and 0.84, DBL2_02 at 0.81, and the variable regions (Fvs) of avelumab (0.83, 0.82) and BMS-936559 (0.64, 0.68), each antibody counted once. The figures are from Anthropic's Binder Gauntlet back-tests.